**Which connection paths let Claude's Office add-ins search the web**

Each time a Claude Office add-in connects, and each time the user switches models, it tests whether searching the web is possible on the current third-party path. Amazon Bedrock never qualifies. Direct connections to Google Cloud Vertex AI or Microsoft Foundry can qualify if the provider permits it, and so can an LLM gateway once the add-in has detected that requests are routed to the Anthropic API, Foundry or Vertex AI. Signing in with a Claude account also provides this feature, called web search.